Claude Fable 5.2 and Claude Mythos 5.2 have the same prices, in USD per million tokens (MTok):

| Base input | 5-minute cache writes | 1-hour cache writes | Cache reads | Output |
| --- | --- | --- | --- | --- |
| $8 | $10 | $16 | $0.20 | $40 |

Both input and output are cheaper than on Claude Fable 5.1 and Claude Mythos 5.1, where a million input tokens costs $10 and a million output tokens costs $50.